**Consent is not completion in MCP URL mode elicitation**

A user agreeing to open an external link tells the MCP client nothing about whether the authorization or payment behind it succeeded. That work happens out of band, and the client learns of its completion only if the server sends a completion notification. SEP-1036, the Model Context Protocol proposal created 2025-07-22 and kept as a record of the accepted design, expresses this consent as `"accept"` in the response's `action` field:

```json
{"jsonrpc": "2.0", "id": 3, "result": {"action": "accept"}}
```

The two other possible values, `"decline"` and `"cancel"`, complete the three-action model shared with form elicitation.